Ingrid is chasing an odd failure that happens midway through her sessions in the Claude Code VS Code extension. She opens the output log, where she used to find a steady stream of detailed lines, and sees that the detail stops once start-up is over.

The log level is the cause. In version 2.1.333 (November 30, 2026), the extension's output log was changed to show Claude Code's debug lines after start-up only at log level Debug. At any other level those later debug lines are not shown, so their absence says nothing about whether the session is healthy. Ingrid sets the log level to Debug, repeats the steps that trigger the failure, and reads the debug lines in the output log.